A city-transit simulation agent piles up history over a long session, and its developer plans to clear old tool calls and old reasoning while it keeps consulting a stronger model.

That combines context editing with the advisor tool (beta, header `advisor-tool-2026-03-01`), and two caveats apply. First, `clear_tool_uses` is not fully compatible with advisor tool blocks. Second, `clear_thinking` with any `keep` value other than `"all"` shifts the advisor's quoted transcript every turn, causing advisor-side cache misses. Cost rises, but advice quality is unaffected. Setting `keep: "all"` keeps the cache stable.

Defaults matter when thinking is on without explicit `clear_thinking` configuration. Haiku models through Claude Haiku 4.5, Sonnet models before Claude Sonnet 4.6 and Opus models before Claude Opus 4.5 default to `keep: {type: "thinking_turns", value: 1}`, which triggers the misses.